**Decision guide: does the Dataproc plugin for Claude fit the task?**

Someone who works with Dataproc and is browsing the Claude marketplace on claude.com can check the Dataproc plugin against three questions.

**1. Does the task involve Dataproc clusters or Dataproc jobs?**
Those two things are what the plugin is listed as handling. Its marketplace description reads "Manage Dataproc clusters and jobs." A person who wants to manage either of them from Claude is within the purpose that the listing states.

**2. What comes with the plugin?**
A plugin's listing names its components under "What's included". For Dataproc, that list holds a single item, a connector that shares the plugin's name. Adding the Dataproc plugin means getting the Dataproc connector.

**3. Is it acceptable for the connector to run locally?**
The marketplace marks the Dataproc connector "Runs on your computer". Whoever adopts the plugin should expect that component to operate on their own machine.

When the work concerns Dataproc clusters or jobs and a connector on the user's own computer suits the setup, the next step is the plugin's page at `https://claude.com/marketplace/plugins/dataproc`. The "Add to Claude" link there opens in a new tab.